**Q: `default_config` vs `configs` in Claude's `mcp_toolset`: what's the difference?**

They differ in scope. Both fields belong to an MCPToolset, the object in the Messages API `tools` array that configures tools from a remote Model Context Protocol (MCP) server in the beta MCP connector. `default_config` is the default applied to that server's tools. `configs` is an object whose keys are tool names and whose values are settings for that one tool.

```json
{
  "type": "mcp_toolset",
  "mcp_server_name": "example-mcp",
  "default_config": { "enabled": false },
  "configs": {
    "tool1": { "enabled": true }
  }
}
```

In this example the server's tools are off by default and `tool1` is switched on individually. The shape belongs to the current format, and the deprecated `mcp-client-2025-04-04` version used `tool_configuration` instead.